Filling a Go struct with the arguments Claude chose for a tool requires finding the tool call among the response blocks and then decoding its input. The Anthropic Go SDK delivers blocks as `ContentBlockUnion` values, which a type switch over `block.AsAny()` separates. The string to decode comes from `variant.JSON.Input.Raw()`.

```go
switch variant := block.AsAny().(type) {
case anthropic.ToolUseBlock:
    var in struct {
        City string `json:"city"`
    }
    if err := json.Unmarshal([]byte(variant.JSON.Input.Raw()), &in); err != nil {
        log.Fatal(err)
    }
}
```